To see bills and vendor credits separately in QuickBooks, a skill needs a report that does not merge them. The accounts payable aging summary fails at this, because it deducts credits inside its buckets. According to the QuickBooks report traps file in Anthropic's Small Business plugin, one call gives each open bill and each credit a row of its own, correctly signed, and that call is `qbo_accounting_get_ap_aging_detail`.